**Recording administrator activity**

To keep a record of what administrators do in a deployment of Claude Desktop on a third-party provider (3P), an organization that uses the Enterprise Admin Console has a feature it can enable. Reviewing what gets captured should come first, because enabling it begins recording across all organizations that share the same parent organization. The feature that does this recording is the Compliance API.